Ingrid plans conferences, and she has three loose files for Claude to work with: a long venue policy, a blank run-of-show template, and a small Python program that checks the schedule for overlaps. She is building a custom skill, a folder with a `SKILL.md` instruction file that Claude loads for matching tasks, and needs to know where each file belongs.

Supporting files go in optional folders next to `SKILL.md`, sorted by purpose. `references/` holds additional documentation Claude can read when needed. `assets/` holds templates, images, lookup tables, and schemas. `scripts/` holds executable code. Her skill ends up like this:

```text
event-schedule/
├── SKILL.md
├── references/
│   └── venue-policy.md
├── assets/
│   └── run-of-show.md
└── scripts/
    └── check_overlaps.py
```

She also mentions each file in `SKILL.md` at the step where Claude should use it.